`set-recurring-invoices` is a skill in the Invoices & Payments for GoHighLevel plugin by MakeBox, listed in the Claude marketplace. It does three things, each after approval: it sets up an invoice that GoHighLevel sends by itself every week, month or year, it lists the recurring invoices that already exist, and it stops one. Its description suggests using it when someone says recurring or repeating.